**We have two Claude prototypes going, one on the Messages API and one on Managed Agents. Can either of them skip refusal handling until we enable the safety checks?**

Neither can skip it, because classifier refusals are always on in both APIs. Safety classifiers are checks that run on requests and responses, and when one declines a request you get a refusal: a normal response with no answer or only part of one. On the Claude API, the status is Available for the Messages API and Beta for Managed Agents, and each API covers only select models, so confirm that your model is listed for the API you use. In the Messages API, test for `stop_reason` equal to `refusal`. In Managed Agents, a refusal ends the agent's turn and the session goes idle.